A careful rollout proceeds gradually and is backed by thorough staging and testing, along with load testing. It handles errors with retry logic and has error handling and logging set up. It also comes with documentation and training, plus monitoring and alerting. These seven practices make up one of the reference answers, the expected responses used for grading, in the evaluation set of Anthropic's Claude Cookbook guide "Retrieval augmented generation" from July 2, 2024.